**Initializer-session structure for the Claude API memory tool**

The initializer-session structure is a pattern for multi-session agent work with the Claude API memory tool (`memory_20250818`), which stores persistent files in `/memories`. A dedicated first session runs before any substantive work and sets up memory artifacts: a progress log, a feature checklist, and references to any setup scripts. Each subsequent session opens by reading those artifacts to recover state. Because `/memories` is pre-seeded, later sessions work within one consistent structure and do not each invent their own organization.